**Servers that update more slowly than laptops**

At a chip design company, remote Claude sessions start through a program that the infrastructure team runs on each server, built from Anthropic's sample. The servers get new software in planned windows, while laptops update sooner, so the server's Claude Code often trails the version that Claude Desktop asks for.

For third-party (3P) deployments, Claude Desktop v19.28495.1 (2026-12-15) loosened the match for SSH sessions that start through an organization's own launcher on the host. Those sessions accept a Claude Code up to ten releases older than the one that Desktop asks for, but not older than 2.1.341. Both limits apply.

A launcher built from Anthropic's sample must be updated to use this, so the team updates its launcher before it relies on the wider range.